**Matching conversation shape to a latency lever**

Suppose two applications run on the Claude API. One asks many follow-up questions about a stack of scanned pages; the other finishes each task in a few plain-text calls. The first uploads a large history again and again, while the second sends small requests already. For long or heavy conversations like the first, the Claude Cookbook recommends a message thread, the beta feature that stores the conversation server-side. For the second kind, a thread has little upload to save.